**Q: So my prompt has grown into a monster, and Claude now returns six separate JSON dicts in one reply. Grabbing everything from the first "{" to the last "}" breaks. Help?**

Ask Claude to wrap each JSON item in named XML tags. The Claude Cookbook recipe "Prompting Claude for JSON mode" (March 3, 2024) suggests this for very long, complicated prompts with multiple JSON outputs, where a brace search fails. Its prompt contains instructions such as these:

```text
Put this dictionary in <athlete_sports> tags.
Put each of these additional dictionaries in separate <athlete_name> tags.
```

Afterward, a regex collects the text inside each tag for `json.loads`. The recipe ran on the legacy `claude-haiku-4-5`, but tagging works on every model. On current models, don't end the request with an assistant message, because that returns a 400.